**Q: My Claude-powered travel assistant feels slow. It often asks for weather in three cities in one turn, and I fetch them in a for loop. Easy win?**

Likely, yes. Run the three lookups concurrently, for example with `asyncio.gather` in Python or `Promise.all` in JavaScript. The Claude API leaves the execution order of these `tool_use` blocks to you, and concurrent execution lowers latency.

The condition is that the operations are independent and read-only. Weather lookups for different cities fit: none changes anything, and none needs another's output. Calls of that kind are usually safe to run in parallel. Check each tool first, since ones with side effects, shared state, or ordering requirements might be better run sequentially. Afterwards, return one `tool_result` per call in a single user message.